**Leaving the environment key out requires a recent worker**

Running a self-hosted Claude Managed Agents (beta) session without the environment key in the sandbox works only if the worker there can operate on the work item's secret alone. That secret is the credential Anthropic issues for the session. Support depends on the installed version. An SDK worker qualifies from Python SDK 1.5.0, TypeScript SDK 0.125.0, or Go SDK 1.72.0 onward. A CLI worker qualifies from `ant` 1.32.0, and it needs `ant` 1.33.0 or later if the session uses memory stores.